Event deltas are a beta feature of Claude Managed Agents that lets a client show the agent's response text while the model is still writing it. Without them, the session event stream carries response text only as buffered `agent.message` events, and each of those is emitted after the model request that produced it has completed. With event deltas, the same text can be rendered incrementally as a live preview during generation.